**What export options do I get for Claude for Government tenant analytics?**

On the tenant admin portal's **Analytics** page (beta), load the days and organizations to cover, click **Download CSV**, and pick a file:

- **Totals**: one line for all selected organizations together.
- **By organization**: a line per selected organization, even one with no usage.
- **By organization, product, and model**: a line for each organization, product, and model with usage.
- **By billing account**: a line per billing account with a selected organization. It's in the menu if your tenant's organizations use more than one billing account.
- **This table**: the table that you loaded, up to 50,000 rows, for ranges of up to 31 days. The menu omits it when the table has one row per organization.